Kustomize users upgrading an MCP tunnel in Claude Enterprise may reach a step that has no instructions for their tool. They use the Helm ones, as do Argo CD users and anyone else deploying with `kubectl apply`. Docker Compose users work from the deployment directory of the install. A step can override these defaults by saying so. The same goes for naming: absent such an override, an install with its own name substitutes it everywhere, linked pages too, for `mcp-tunnel`.